**Our provisioning script dies with `MCP server URL host "{host}" is not allowed` (our host filled in). Is my URL malformed? This is self-hosted Claude Managed Agents.**

That message concerns the allowlist. It comes back with status `400` when you save an agent whose Model Context Protocol (MCP) server host hasn't been allowed on your self-hosted server. Open the settings file and list the exact hostname under `mcp.allowed_hostnames`:

```yaml
mcp:
  allowed_hostnames:
    - mcp.example.com
```

When other services run on the same host, include the port and write `mcp.example.com:443`. Apply the settings change, and only then let the script save the agent. Compare the names closely too: an entry doesn't extend to subdomains, so allowing `example.com` still produces this error for `mcp.example.com`.